**Claude in Chrome and live dashboards**

Claude in Chrome lets Claude read current numbers from live dashboards while Claude Cowork builds a deck. Claude opens the dashboards named in the prompt, such as Looker and Delighted, in new browser tabs and pulls the figures directly from them. In Claude Academy's board-deck example, this is how Claude obtained a $4.6M revenue figure from Looker and an NPS score of 47 from Delighted.